Claude Cowork tasks started from the Claude Desktop app use that app as the link to the user's computer. Claude reaches local files through the app while it is open, and it saves deliverables to the computer in the same way. The files that Claude uses in the task are processed on Anthropic's servers, even though they are stored locally.